The `slack` argument of the Terraform resource `anthropic_beta_claude_tag_slack_channel` holds Slack's own workspace and channel IDs. Changing it replaces the resource, which affects two channels. The old one is removed from Claude Tag, and that can't be undone. The new one, if it is already set up, has its omitted settings cleared as in any first apply: `enabled`, `instructions`, `model`, `environment_id`, and `guest_policy`. The Claude Tag API is a beta for Claude Enterprise organizations.